# Four mistaken beliefs about Enterprise Frontier Safeguards on Amazon Bedrock

Each belief below sounds reasonable, and each is wrong for Enterprise Frontier Safeguards (EFS) on Amazon Bedrock, which is in beta.

## "An administrator can switch it on in the Claude Console."

For Bedrock, the Claude Console is the wrong place. AWS is where an organization obtains access to EFS, and AWS is also where the organization sets it up.

## "Anthropic's EFS pages explain how to handle storage and keys on Bedrock."

The other pages of Anthropic's EFS guide describe the Claude Console. On Bedrock, a single AWS guide covers the setup itself along with storage, keys, and Safety Cases:

https://docs.aws.amazon.com/bedrock/latest/userguide/anthropic-efs-enterprise-data-controls.html

## "The status reads `enabled`, so EFS is running."

That status can appear before EFS is live. What makes EFS live is the organization connecting its own Amazon S3 bucket. In the meantime, Bedrock keeps copies of the organization's prompts and responses in AWS-managed storage, a setup that doesn't count as EFS no matter what the status shows. The useful check is therefore whether the bucket is connected.

## "A BAA with the cloud provider makes health data acceptable."

A Business Associate Agreement (BAA) with the cloud provider changes nothing here. EFS on Bedrock must not be used for traffic that includes protected health information (PHI), whether or not such an agreement exists.